A data analyst exporting her organization's user profiles from the Claude API got the first batch without trouble. She then tried asking for "page 2" with a plain number, as she does with other services, and wondered how to tell when she had everything.

The List User Profiles endpoint, `GET /v1/user_profiles`, paginates with a cursor, a string that the service hands back to mark the next page. The first request leaves out the `page` query parameter. Each response includes `next_page`, and that value goes into `page` on the following request. Here the shell variable `NEXT_PAGE` holds it:

```bash
curl -G https://api.anthropic.com/v1/user_profiles \
    --data-urlencode "page=$NEXT_PAGE" \
    -H 'anthropic-version: 2026-10-21' \
    -H "Authorization: Bearer $ANTHROPIC_API_KEY"
```

She repeats this until `next_page` is `null`, which means there are no more results.